**We only run Python, so can we skip retesting?**

*Claude never needs a shell in our app. I assume moving off `code_execution_20250522` can't break anything for us.*

That assumption covers the workflow but misses the code that reads the response. Python-only workflows need no changes when you upgrade the code execution tool to `code_execution_20250825` or later, and Python execution keeps working as before. The blocks that report the outcome do change, though. The Claude API no longer sends the earlier Python result blocks, typed `code_execution_result`. In their place it sends new types for Bash and file operations: `bash_code_execution_result` and `text_editor_code_execution_*_result`.

If your app inspects result blocks programmatically, review that logic and test it against the new types before release.